**Setting up the bioRxiv connector in Claude**

The bioRxiv connector, which gives Claude access to bioRxiv and medRxiv preprints, has separate setup steps for organization Owners and for individual users.

An Owner on a Team or Enterprise plan:

1. Navigates to Admin settings > Connectors.
2. Clicks "Browse connectors".
3. Clicks "bioRxiv".
4. Clicks "Add to your team".

An individual Claude user:

1. Navigates to Settings > Connectors.
2. Finds "bioRxiv".
3. Clicks "Connect".